A turn has just ended with a `session.error` event of type `model_request_failed_error`, and your self-hosted Claude Managed Agents server gets its gateway tokens through `oauth_exchange`. A failure of the assertion callback or of the token endpoint produces exactly this result. You don't need a new session, since the current one can still be used. For the cause, read the server log and find the line with `credential supplier failed`.